Sam runs sales webinars and asks a contractor to place two live panels over the Zoom meeting: an external pricing page on one side and a countdown on the other. The contractor checks the Layers API reference in the partner-built Zoom plugin of Anthropic's knowledge-work-plugins repository and finds two limits on the Zoom Apps SDK's `drawWebView()` method.

The first concerns content. The webview renders the app's home URL as configured in `zoomSdk.config()`. It is an off-screen rendering of the app itself, not a configurable URL, so `drawWebView()` cannot be pointed at an outside page. The second concerns number. Only one webview is allowed per rendering context, and there is no multi-webview support. The method's options cover `x`, `y`, `width`, `height` and `zIndex`. Whatever Sam wants shown in the webview has to be rendered by the app itself, within that single webview.